Four tasks have to be done when a Windows app built on the Zoom Meeting SDK is released or published: ship the SDK files found in `\bin`, ship the Microsoft Visual C++ runtime libraries the app needs, leave the protected SDK files with their existing signatures, and run the cleanup command, `cptinstall.exe -uninstall`, when users upgrade. This list opens the deployment guide for the Windows Meeting SDK, which is part of the partner-built Zoom plugin for Claude in Anthropic's knowledge-work-plugins repository.